Tomás has to propose a new notifications service. He dreads two chores: fitting his ideas into the company's proposal format and digging through the wiki for earlier attempts.

In Claude Cowork, the Engineering plugin's `/system-design` skill is a starting point for this. It designs systems, services and architectures, and it comes already structured to fill an RFC (request for comments) template and to look up prior art, meaning past work on the same problem, across a wiki. Tomás adds the plugin and runs `/system-design`.

His admin may manage plugins and may not have made this one available yet. In that case he skips the plugin step. A plain prompt asking Claude to look up prior art and draft the design doc in his RFC template works without it.